# Worked example: a Vertex pass-through gateway for Claude for M365

An IT team runs LiteLLM as an LLM gateway in front of Google Cloud Vertex AI and wants the Claude Office add-ins to use its native Vertex pass-through.

**Step 1: set the manifest parameters.**

| Parameter | Value |
| - | - |
| `gateway_api_format` | `vertex` |
| `gateway_url` | `https://litellm.example.com/vertex_ai/v1` |
| `gcp_project_id` | The team's Google Cloud project ID |
| `gcp_region` | The team's Vertex AI region |

The URL has to include the API-version segment, here `/v1`. Both `gcp_project_id` and `gcp_region` are required because the add-in builds the request path from them.

**Step 2: expose two endpoints under that URL.**

```text
POST /projects/{project}/locations/{region}/publishers/anthropic/models/{model-id}:rawPredict
POST /projects/{project}/locations/{region}/publishers/anthropic/models/{model-id}:streamRawPredict
```

The first returns a complete response and the second streams. The team adds no model-listing route: with `vertex`, as with `bedrock`, the add-in does not call `GET /v1/models`. It tries models from a built-in list, sending test requests until one responds.

**Step 3: preserve the version field.** In this format the SDK writes `anthropic_version` into the request body, whereas the `anthropic` format uses an `anthropic-version` header that the gateway forwards. The team confirms that the body field reaches Vertex AI, since losing it may reduce functionality or stop the add-in from working.

**Step 4: add the CORS origin header.** The taskpane is served from `https://pivot.claude.ai`, which makes each gateway call cross-origin. The gateway returns `Access-Control-Allow-Origin: https://pivot.claude.ai` (`*` also works) on GET, POST, OPTIONS and error responses alike. Covering the preflight alone is insufficient, and the browser drops responses lacking CORS headers without notice.